`max_tokens` is a request parameter of the Claude API, and setting it to 1 limits Claude's response to a single token. The evaluation output in the Claude Cookbook's "Retrieval augmented generation" guide (July 2, 2024) confirms both the parameter name and the value. In the request it appears as:

```json
"max_tokens": 1
```